**Worked example: confirming machine matches in a Claude for Manufacturing floor layout**

This walk-through follows the setup instructions for the floor view, the plant schematic in the daily-production-report skill of the Claude for Manufacturing plugin. A user has attached a floor plan.

The skill has Claude open with the count: *"I read 23 machines and 4 unlabeled shapes, in 5 areas."* The user can then tell at a glance whether a machine was missed, and a count that differs from what the plant expects is the first thing to check.

Next comes one table per zone or area, in the drawing's own order. A row could look like this:

| Label (verbatim) | Read mark | Position | Proposed match | Why |
|---|---|---|---|---|
| `Haas VF4 #2` | `clear` | Cell B, upper left | `Haas VF4 #2` → `HAAS-VF4-02` | name |

The read mark records whether the label was legible, and the reason is the name, the cell, or both. Candidates come from the asset list of the plant's consolidated dataset, not from memory of earlier runs.

For the whole drawing, Claude reports labels with no plausible asset (*"Bandsaw: no asset by that name in the data"*) and assets that no label matched (*"HAAS-UMC-01 has no machine on the drawing"*). Had both lists been empty, it would say so. It also asks whether any of the 4 unlabeled shapes is a machine.

Because 23 is above about 12 machines, confirmation runs a zone at a time: show a zone, take its yes, save, move on. *"Yes to Cell 1 as shown"* covers the rows shown in Cell 1 only, and a blanket "looks good" confirms no row that the user did not see. The label `Puma 3` could match `DOOSAN-PUMA-03` or `DOOSAN-PUMA-07`, so Claude proposes neither and asks which. Unanswered zones stay `proposed` and draw no figures.